**Decision guide: remove, withdraw, or sign out in Claude Enterprise**

An administrator who needs to cut off someone's access to a Claude Enterprise (claude.ai) organization has several tools. The situation determines which applies.

**The employee is leaving and is already a member.** Use the Admin API to look them up by email (in Python, `client.organization.users.list(email="departing@example.com")`), take the `id` from the result, and send `DELETE /v1/organizations/users/{user_id}`. If they held a seat, it goes back to the pool.

**The employee is leaving but never joined.** The email lookup comes back with no member, so there is nothing to delete. List the organization's invites, find theirs in the `pending` state, and withdraw it.

**The employee is staying, but a device is lost or stolen.** Sign-out, which is in beta, ends their sessions without removing them. Whichever route below you take, begin at the identity provider by signing them out or disabling the account. Otherwise the device's identity provider session or the person's mailbox lets whoever has the device sign in to Claude again.

- *A key is ready.* With the `write:members` and `read:members` scopes, run the same email lookup, check the result because variant spellings of an address also match, and call `POST /v1/organizations/users/{user_id}/sign_out`. Creating this key before an incident is the recommended preparation.
- *No key exists.* An owner can open the Members page of claude.ai organization settings and choose **Sign out everywhere**, which replaces the lookup and the API request.
- *The device is the owner's own.* That action cannot be applied to the owner's own account. The owner signs out their sessions from their account settings in claude.ai.